Imagine a latency report for a Claude API app with a single column: seconds until anything appears for the user. After a configuration change that column improves, yet the real reply could now be reaching people later, and the report would not show it. Adding two columns, time to first text and time to finish, exposes that effect while the first column stays the primary measure. The kind of change that calls for all three is an adjustment to `display`, the thinking configuration field that controls what streams during thinking.